A developer's coding agent for a smart-home firmware repository has a delegation function that launches a helper agent, holds on until the helper is done, and returns the helper's output as its own return value. While that function is open, the main agent on Claude Fable 5.1 can do nothing else.

Two changes let the lead agent keep working. The tool that starts a subagent (the helper) should return immediately instead of holding until the work is finished. The subagent's result then travels separately: once it is ready, the developer's code passes it back to the lead in a later `user` message. A separate tool for waiting on a result completes the setup. On coding tasks, this arrangement lowers average time to completion for Claude Fable 5.1, although the model still often waits.